Suppose an administrator of Claude Desktop on 3P wants a `client` label that is mandatory on projects and chats and is sent to the model provider as `X-Client`, plus an optional `team` label offering `Audit` or `Tax`. Each label becomes one object in an array:

```json
{"usageTags": [{"name": "client", "required": true, "chatsAndSessions": "required", "header": "X-Client"}, {"name": "team", "values": ["Audit", "Tax"], "chatsAndSessions": "optional"}]}
```

These labels are usage tags, a beta feature from Claude Desktop 18.57950.1 onward, with `chatsAndSessions` and `header` taking effect from 19.28495.1. The setting that holds the array is `usageTags`.